Two limits apply to `read:org_audit` when an Enterprise Admin API key is created with it. The first concerns who: in Claude Enterprise, the primary owner alone can create a key carrying this read-only audit scope. The second concerns reach: a newly created key covers just the organization it was created in, not the other organizations linked under the same parent organization.